Pulling four clean fields out of a sales email, so that `claude-opus-5-6` answers with `{"name": "John Smith", "email": "john@example.com", "plan_interest": "Enterprise", "demo_requested": true}`, starts with describing those fields in a schema:

```json
{
  "type": "object",
  "properties": {
    "name": {"type": "string"},
    "email": {"type": "string"},
    "plan_interest": {"type": "string"},
    "demo_requested": {"type": "boolean"}
  },
  "required": ["name", "email", "plan_interest", "demo_requested"],
  "additionalProperties": false
}
```

Send it with the email text in a Claude API request, then read the JSON from the text content block of the response. The feature doing this work is structured outputs.